**Spending one case to protect all the others**

A full eval pass on a Claude-powered app pays for every case, so a problem found afterward wastes the whole pass. Checks that cost one case at most are cheap by comparison. They ask whether a changed config setting is accepted, whether the runner's resolved scope matches the approved plan, and, ahead of unattended or expensive passes, whether errors and latency resemble the baseline. In `/claude-api hillclimb` these are the three gates: premise-probing config levers, printing the resolved scope, and running a canary.